**I run content strategy for a small team and I'm not really an SEO specialist. Am I right that the Semrush plugin for Claude is still meant for people like me?**

Yes. The Semrush listing in the Claude marketplace names four audiences that the plugin is built for: SEO analysts, content strategists, marketers and growth teams. Content strategists appear on that list right beside the SEO analysts, so the Semrush plugin isn't aimed only at search specialists. Its stated coverage, which includes keyword research, competitor analysis, and traffic and market analytics, is reached in natural language, by asking a question.